**Representing a conversation in a Claude API request**

A conversation with Claude has two sides, and a request to the Claude API marks which side each message comes from. The person's messages take `role: "user"`, and Claude's take `role: "assistant"`. What is said goes in `content`. These objects are gathered into a list and handed to `messages.create` as the `messages` parameter. In the Anthropic TypeScript SDK, an exchange followed by a new question is written as:

```typescript
messages: [
  { role: "user", content: "What does add(a, b) do?" },
  { role: "assistant", content: "It returns the sum of a and b." },
  { role: "user", content: "Can you show an example?" },
],
```